**Incident write-up: limits went up, but the request queue never emptied**

*Context.* An example Claude Enterprise organization built a bot on the Spend Limits API, which only Claude Enterprise organizations can use. Members ask for a higher limit by clicking **Request more usage** in claude.ai, and that click creates a spend limit increase request. The API cannot create such requests. The bot's job was to grant them.

*Symptom.* Members received their higher limits, yet their requests stayed `pending`. Since a member can hold just one `pending` request at once, those members could not ask again.

*Cause.* The bot granted each raise with `POST /v1/organizations/spend_limits`. Setting a limit directly through that endpoint does not transition a pending request.

*Fix.* The bot now calls `POST /v1/organizations/spend_limit_increase_requests/{id}/approve`. That call resolves the request and writes the very per-user spend limit row that the direct endpoint writes.

*Follow-up on email.* An approval or denial makes Anthropic email the member by default. The bot already posts its own chat message, so it sends `suppress_notification: true` with the approve call to avoid a duplicate notice. The deny call accepts the same flag.

*Follow-up on reporting.* The team's dashboard had counted every `approved` request as an explicit approval, which overstates the case. That status covers three routes: an admin approved the request explicitly, a different admin action raised the member's limit, or Anthropic support raised a limit on the organization's behalf. The dashboard now labels the column "resolved with approval". It also stops polling any request that reaches `approved` or `denied`, as both of those statuses are terminal and `pending` is the only other one.